Otto Travel, a business travel plugin for Claude, adds loyalty numbers automatically to every reservation, according to its Claude marketplace listing. Among the tools on that listing, which are the named operations the plugin offers, two refer to loyalty programs:

- `read_loyalty_programs`
- `write_loyalty_program`

The read tool's name uses the plural "programs", while the write tool's name uses the singular "program".